The opinions that Farhan Thawar of Shopify gives in the December 3, 2026 webinar on claude.com are the speaker's own, and the event listing says they do not represent Anthropic. Thawar appears as a guest in the Guest Lecture Series on Engineering Leadership, and the installment in question is titled "Engineers, agents, and Black Friday: what Shopify learned at peak."